The numbers look suspiciously small. An e-commerce company uses Claude Platform on AWS to write product descriptions, and its usage report shows far less traffic than the catalog team knows it generates. The cause is regional scope. On Claude Platform on AWS, each request to the Usage and Cost Analytics API covers only one region's workspaces, and this company's code calls Claude in three regions while the script queried one.

The fix starts in the code: list every region that the application uses. Then run the same read once per region and add up the results. That applies to both endpoints, `GET /v1/organizations/analytics/usage` for token counts and `GET /v1/organizations/analytics/cost` for amounts in cents. The three token results sum to the full token profile, and the three cost results sum to the full spend. These report reads consume no tokens.